A furniture retailer uses the Claude API to turn supplier descriptions into structured catalog records. During testing, a few responses stop early with only part of a record filled in. The app does nothing to recover, and the lenient grader passes them because the fields that exist look right.

These responses ended with a `schema_enforcement_failed` stop. When the app doesn't recover from that stop, an eval should treat it the way it treats a refusal: as a graded outcome, not an error, recorded under its own metric. That keeps these cases from being summed with zeros for wrong answers.

The partial output must never be scored as a pass. The retailer's grader should therefore check for an unrecovered `schema_enforcement_failed` stop and withhold the pass, however plausible the completed fields appear.